**How many suggestions one MCP completion response can hold**

One hundred is the upper limit on autocompletion suggestions in a single response from a Model Context Protocol (MCP) server. A server that finds more than 100 matches for a prompt argument or resource template argument cannot send them all in one reply to `completion/complete`. The suggestions it does send come ranked by relevance. Both the cap and the ranking apply to the `values` array of the result's `completion` object.